**Q: close-month skill, Anthropic small-business plugin: what arguments, what defaults?**

There are two arguments, and both have defaults. `--month` picks the month to close, written in `YYYY-MM` format, and it defaults to the previous calendar month. `--save-to` picks where the output is saved and accepts three values:

- `files`, meaning Drive / OneDrive, which is the default
- `desktop`
- `both`

With neither argument given, the close-month skill closes last calendar month and saves to Drive / OneDrive. To close a different month, supply it through `--month`. To keep one copy in Drive / OneDrive and another on the desktop, set `--save-to` to `both`.